The Zoho Mail MCP connector, which lets AI assistants interact with email and mailbox data using natural language, lists four tools on its Claude marketplace page. Every name begins with the prefix `ZohoMCP_`:

```
ZohoMCP_executeTool
ZohoMCP_getFeatures
ZohoMCP_getSchema
ZohoMCP_listTools
```

The page on claude.com gives these names under the heading Tools without describing each one individually.